`tres-cost-basis` is the skill in the TRES Finance plugin for Claude Code that manages cost basis end-to-end through the TRES MCP. Its scope includes the cost basis strategy (FIFO, LIFO, AVG and others), triggering a recalculation, per-asset results, financial issues, fixes for missing fiat values, reevaluations and impairments, spec-ID rules, and exports of cost basis reports.